Over two years, an energy consultant named Kwame has written Python programs that clean meter exports, project costs and draw charts. Today he runs them himself and pastes the output into his agent's prompt, which makes him the slow link in every analysis.

The Bash tool in the Claude Agent SDK removes that step. According to the Claude Cookbook tutorial "The chief of staff agent" (September 12, 2025), Bash lets an agent run Python scripts directly, among other things. That gives it procedural knowledge, complex computations, data analysis and integrations beyond its native capabilities. Processing data files, running financial models and generating visualizations are all good uses. In the Python SDK, Kwame follows the tutorial's configuration with `allowed_tools=["Bash", "Read"]` in `ClaudeAgentOptions`, stores his scripts where the agent can reach them, and adds notes on what each one does and how to call it.